**Q: What does "waits on you" mean for a tool call in Claude Managed Agents async tools?**

It describes a call that needs something from your side. A call waits on you for as long as it needs a confirmation or a result from your application. In a self-hosted sandbox, the term also covers a call that needs one from your worker. The state has a practical consequence in sessions with async tools, the beta feature that lets the agent keep working while calls run: your client has to answer each such call when its event arrives. It is distinct from "open", which describes any call that doesn't have a result yet.